A failed crew job cannot be cleared by rewording a pull request. In the `pr-review-crew` quickstart of anthropics/claude-quickstarts, if the last review of a given head failed, a run triggered by an edit ends in failure too. A fresh review from an edit happens only when the head has no review so far or the pull request's base has changed. These are the pull request review crew's rules for edits of the title or description.